**My nightly script needs a complete inventory of our Message Batches. What's the least code that gets all of them from the Claude API in Python?**

A `for` loop over the list call is enough. List methods in the Claude API are paginated, meaning that results arrive in pages and not in one response. The Anthropic Python SDK hides that from you when you iterate: it fetches more pages automatically as the loop needs them.

```python
from anthropic import Anthropic

client = Anthropic()

all_batches = []
for batch in client.messages.batches.list(limit=20):
    all_batches.append(batch)
print(all_batches)
```

The loop carries on past the first page, so `all_batches` ends up with the items from all pages. Your script has no cursor to track and no follow-up requests to write.